**How Anthropic's founder profiles introduce the person behind the keyboard**

To show more of the person behind the keyboard, Anthropic's "Day zero: founder stories" series asks founders one shared set of what it calls "silly questions." In the profile published on May 1, 2026, the founder responding was Kostiantyn Vlasenko, maker of Respiro, a stress management app for iOS. That set of questions carries the name Claude Code Day Zero Questionnaire™.